**Q: Must I upload an MCP resource as a file before Claude can summarize it? Seems like an extra round trip.**

An upload isn't required. The Anthropic Python SDK's `mcp_resource_to_content` helper converts a Model Context Protocol (MCP) resource into a content block, which goes directly into the user message beside your instruction:

```python
from anthropic.lib.tools.mcp import mcp_resource_to_content

resource = await mcp_client.read_resource(uri="file:///path/to/doc.txt")
response = await client.beta.messages.create(
    model="claude-opus-5-6",
    max_tokens=1024,
    messages=[
        {
            "role": "user",
            "content": [
                mcp_resource_to_content(resource),
                {"type": "text", "text": "Summarize this document"},
            ],
        }
    ],
)
```

This assumes an `AsyncAnthropic()` instance named `client` and your own initialized MCP session named `mcp_client`. Conversion throws `UnsupportedMCPValueError` when the Claude API doesn't support the value, for example an unsupported MIME type.